Multiagent, as Anthropic's "Ship Your First Managed Agent" workshop describes the Claude Managed Agents feature, is a coordinator with a roster of agents, each running as a thread. In the workshop the coordinator is an incident commander and the roster holds an investigator. Memory stores, another feature on the workshop's list, are persistent folders mounted into the session, and each one is either read-only or read-write.